# Decision guide: which branch to take in a Zoom Video SDK for Web app

Several points in a Zoom Video SDK for Web app come down to reading one value and choosing a path. The choices below come from the web reference in the partner-built Zoom plugin, part of anthropics/knowledge-work-plugins. Here `client` is the SDK client and `stream` is its media stream.

**Did `client.join(topic, signature, userName, password)` throw?** The reference lists three common join errors, and its example catch block tells them apart by testing what `error.reason` includes.

| Error | Cause | Text matched in `error.reason` | Response |
|---|---|---|---|
| `Invalid signature` | JWT expired or malformed | 'signature' | Generate a new signature and retry |
| `Session does not exist` | Host hasn't started yet | 'Session' | Show "Waiting for host..." and poll |
| `Permission denied` | User denied camera or microphone | 'Permission' | Guide the user to enable permissions and request again |

**Did a `peer-video-state-change` event arrive?** Read `action` and `userId` from the payload. If `action` is 'Start', await `stream.attachVideo(userId, VideoQuality.Video_360P)` and append the returned element to a container. If it is not ('Stop' is the other value), await `stream.detachVideo(userId)`.

**Did a participant leave?** The `user-removed` event calls for `stream.detachVideo(payload.userId)` to clean up that person's video element.

**Are you about to share a screen, or show one?** Ask `stream.isStartShareScreenWithVideoElement()` first. Use a video element if it returns true and a canvas element if it does not. Sending begins with `stream.startShareScreen(element)` and finishes with `stream.stopShareScreen()`.